**Q: Okay, my LlamaIndex router with Claude is built! How do I actually ask it something, and what should I expect it to do with different sorts of questions?**

Call `query()` on the router and read the answer text from `response.response`. In the Claude Cookbook RouterQueryEngine notebook (March 1, 2024), `query_engine` is a `RouterQueryEngine` whose tool list holds a summary tool first and a vector tool second. In Python:

```python
response = query_engine.query("What is the summary of the document?")
print(response.response)

response = query_engine.query("What did Paul Graham do growing up?")
print(response.response)
```

In the notebook, which uses Claude Opus 5.5 over a Paul Graham essay, the first question was routed to query engine 0, the summary tool. The second, asking for particular details, was routed to query engine 1, the vector tool.